**No GitHub option in a Claude chat**

A Claude chat won't offer a way to add a repository until a GitHub account has been connected to Claude. The connection is made at https://claude.ai/customize/connectors/integration-github, the page for Claude's GitHub integration. That page displays either **Connect** or **Add** for GitHub, and you select whichever you see. Afterward the chat shows **Add from GitHub**. Team and Enterprise users also need GitHub turned on for their organization before they can connect.